A slide for an internal tech talk at a board-game rules app says, "Pick the Azure-run setup and every byte stays in Azure." The speaker wants to verify the claim before presenting it.

It overstates the case. For Claude in Microsoft Foundry deployments that use the Hosted on Azure option, Anthropic processes prompts and completions on Azure infrastructure and stores retained content there. Retained content includes content that Anthropic's safety systems flag for Anthropic to review.

A second category sits elsewhere. Operational data, which contains no prompts or completions, is stored on Anthropic's systems outside Azure. Safety classifier scores, identifiers, and usage and billing data are examples.

An accurate slide needs two lines: one placing prompt and completion processing and retained content on Azure, and one placing operational data with Anthropic.